A cloud engineer supporting a real-estate listing assistant gets a short ticket: prepare our AWS account so Anthropic can write Claude data to us. He creates an empty Amazon S3 bucket and asks whether anything else is needed.

Two more things are. For customer-owned storage on Amazon S3 in Enterprise Frontier Safeguards (EFS), a beta offering that keeps workspace data in the customer's bucket, the customer creates three kinds of resource in their own cloud account:

1. The S3 bucket, which holds the data.
2. An encryption key, which encrypts the bucket.
3. Roles, which give Anthropic access to the bucket.

All three are the customer's to create, so his ticket still needs the key and the roles. On Claude Platform, he then connects them in the Claude Console.